`claude_artifact_type_default_updated` (object `ClaudeArtifactTypeDefaultUpdated`) is an activity in Anthropic's Compliance API feed at `GET /v1/compliance/activities`. It records that an organization's default Claude artifact for an artifact type, for example its default design system, was set or cleared. The `action` field is `"cleared"`, `"set"` or `"unspecified"`. The `scope` field says whose default changed and is `"org"` or `"unspecified"`. Neither artifact named in the activity is itself modified.